**Our shipped UI keeps wandering away from our design system. Can Claude catch that for us, and how long does it take to get going?**

Yes. Design system drift review is a Claude Cowork use case built for this, and it takes about 15 minutes. "Drift" means any place where the real product no longer matches the team's design system. Claude looks at two kinds of work: screens that have already shipped and pull requests that are still open. It compares them with your design system and flags each spot where they depart from it. That covers both the mismatches already live in production and the ones that are about to be merged.